**`input_json_delta` events for browser member calls**

`input_json_delta` is the streaming event that carries a tool call's input in a Messages API response. With the Claude browser use tool, every member call (`navigate`, `left_click`, `read_page` and the others) delivers its entire `input` in a single complete `input_json_delta`. Whole-input streaming is the only mode this client toolset supports. The toolset is declared with this `tools` entry:

```json
{ "type": "browser_toolset_20260801" }
```